An incoming vendor bill has to be read, tied to a vendor and given accounts and tax codes. The Arfiti plugin for Claude has a skill that carries a single bill through those steps from start to finish in Arfiti, working only through the MCP tools. It either finds the vendor or delegates that step, and it draws account and tax-code choices from vendor defaults and history, among other sources. The skill's name is arfiti-bill-processing.